`claude_artifact_connector_share_revoked` is a Claude Compliance API activity recording that a member's share of a connector (MCP server) on an artifact was revoked, so the artifact no longer runs that connector's calls with the member's access. The `actor` is whoever revoked it, or the system when the sharing member was found to have view access only. `shared_by_user_id` is the tagged ID of the member whose share it was. The record also has `claude_artifact_id` and `mcp_server_id`.